**Our plugin uploads in Claude Enterprise worked fine all month, and this morning the Plugins API answers 400 with `cmek_key_disabled`. A teammate saw `cmek_key_network_blocked`. Did we break our request format?**

Neither code points at your request. Both come with status 400, and both say that your organization's customer-managed encryption key (CMEK) is unavailable. When an organization uses such a key, it encrypts each plugin version's files and five of its fields.

While the key is unavailable, archive downloads, plugin creates, version creates, and served-version changes return one of these two codes. Reads and lists normally keep working, with the encrypted fields returned as `null`. Restoring the key clears the errors.